A vineyard manager has thousands of photographs of grape leaves and wants software to spot damage in them. She already works with Claude most days and wonders whether it can be linked to a service built for image analysis.

The Claude marketplace has a plugin for this kind of work, called Roboflow. It connects an AI agent such as Claude to Roboflow, and its tagline reads "Build, search, and run computer vision with Roboflow". Computer vision, meaning software that interprets images, is the field her leaf problem belongs to.

To set it up, she visits claude.com/marketplace/plugins/roboflow and chooses "Add to Claude", a link that opens in a new tab. Roboflow's listing says the agent gains Roboflow tools and skills once the connection is made.